# Who Can Obtain a Token? Reading an AWS STS Federation Rule

Workload Identity Federation (WIF) lets AWS workloads reach the Claude API by exchanging an identity token at `https://api.anthropic.com/v1/oauth/token`. On the STS path, the `GetWebIdentityToken` API returns an AWS-signed OIDC token that asserts the caller's IAM identity. A federation rule then determines which identities are accepted.

Consider a rule whose `subject_prefix` is `arn:aws:iam::123456789012:role/*`. The wildcard takes in all IAM roles in account `123456789012`. The set of callers who can obtain a federated Anthropic token is therefore every principal that can assume any of those roles. The narrow form spells out the complete ARN and omits the trailing `*`, which keeps the account's other roles from matching:

```
subject_prefix: "arn:aws:iam::<account>:role/<role-name>"
```

A rule can also verify the AWS account ID separately. The token's `https://sts.amazonaws.com/` claim has an `aws_account` field, and a CEL `condition` on the rule can match against it. This gives a second check if the subject prefix is ever set wrongly.

After tightening a rule, run an exchange from the workload and read the outcome. An accepted exchange yields an `access_token` whose value starts with `sk-ant-oat01-`, plus `expires_in` expressed in seconds. A failed one can come back as a `401` `authentication_error` that says only `Authentication failed`. To learn why it was denied, open the Claude Console's authentication history page at `https://platform.claude.com/keys/workload-identity?tab=history`.